Hundreds of independent gyms subscribe to a membership-management platform whose features run on Claude. Its lead engineer wants to upgrade them to Claude Opus 5.6 while keeping the company's existing arrangement, under which Anthropic doesn't store prompts and outputs.

That arrangement is legacy zero data retention (Legacy ZDR), and a company that runs a platform offering Claude to its own customers has two steps to complete for Claude Opus 5.6. First, it asks its Anthropic account team to confirm that it is eligible, because not every Legacy ZDR organization is. Second, it accepts the Platform Zero Data Retention terms, unless terms signed earlier already cover the model.

One exception exists: if the account team confirms that the company has only non-promptable offerings, those offerings don't need the Platform Zero Data Retention terms. These rules don't apply to requests that use Enterprise Frontier Safeguards or to apps that use App Attest.